Compaction on the Claude API replaces older turns of a conversation with a summary that the model writes on the server. Writing the summary is itself a generation and takes time. In long sessions the main latency lever is therefore which turn waits for it. Since compaction changes what the model sees, check recall of earlier content on an eval, the workload's quality test.